A planning analyst at a retailer cannot refresh her projections until last month's numbers stop moving, and she asks the accounting team when that happens. The team follows the close-management skill from Anthropic's finance plugin, whose checklist ends with Close Day 5 (T+5), the fifth business day after month-end.

Six things happen on T+5. Any final adjustments from management review are posted. The financial statements are finalized, a step the skill calls the hard close. The period is locked in the ERP/GL system, where GL means general ledger. The financial reporting package is distributed to stakeholders, and forecasts and projections are updated based on actual results, which is the analyst's task. The checklist's last item is a close retrospective to identify process improvements. Her update therefore belongs on the same day as the hard close and the period lock.